A user may want to see how business competitors compare, refresh an out-of-date internal document with information from the web, or get help prioritizing and acting on items from a calendar and email. Claude handles tasks like these with its research feature, which is optimal for comprehensive information gathering and creates in-depth reports from multiple sources.